**The seven steps to build and publish a Claude plugin**

Building and publishing a Claude plugin follows seven steps, in this order:

1. Lay out the plugin folder and manifest, referencing any MCP server it uses.
2. Write the skills.
3. Build the MCP server, if the plugin needs to reach your product or data.
4. Add interactive UI with MCP Apps, which is optional.
5. Test the plugin in Claude.
6. Publish to Anthropic's directory and maintain the listing.
7. Measure whether people use it.